# Worked example: reviewing Claude's change in the Claude Desktop Code tab

Priya uses Claude Desktop v2.19675.0 on Windows. She asked Claude to refactor a date parser in a Code tab session that runs in a worktree, a separate Git checkout for that session.

**Making room.** She presses Ctrl+. to hide the sidebar, and it stays open. That shortcut (Cmd+. on macOS) was removed in v2.9939.2 (2026-09-24). Ctrl+B (Cmd+B on macOS) still shows and hides the sidebar, so she uses it.

**Leaving feedback.** She opens the parser in the Files pane, clicks the + beside a line, and writes, "Handle an empty string here." For a longer block she selects the text and chooses Add comment. Both methods arrived in v2.19675.0 (2026-10-01). The comments are sent with her next message, so she types "Please address these" and sends it.

**Raising effort.** The edge cases are hard, so she sets effort to Max. When she later opens a second session for a small fix, it does not start at Max. Version 2.16120.0 (2026-09-29) limited Max to the current session, as in the Claude Code CLI. It also fixed a bug in which changing effort in an open session changed the model that new sessions started on.

**Coming back.** After three weeks away, she finds the worktree intact. Version 2.16120.0 changed cleanup so that a worktree is kept until its session is archived, whatever the idle time. A second worktree that she created herself under `.claude/worktrees` is also there, because the app never removes those.